While maintaining an internal code-review bot written with the TypeScript Agent SDK, Hannah reads that a capability she wants requires a particular Claude Code version. Her `package.json` lists only `@anthropic-ai/claude-agent-sdk`, with a number that starts with 0.3, and she can't tell which Claude Code release she actually has.

The two version numbers are linked. The TypeScript Agent SDK bundles a Claude Code binary, and the SDK's version tracks the version of that binary. SDK v0.3.191, for example, bundles Claude Code v2.1.191: the patch number, the last of the three, is the same.

This gives Hannah a simple check. She takes the patch number from the Claude Code version that the feature requires and compares it with the patch number of her installed SDK. A feature that needs Claude Code v2.1.191 needs SDK v0.3.191 or later. If her SDK's patch number is lower, she upgrades the package.